`agent_toolset_20260401` is the type of the single entry in the agent's `tools` array in the example response of Get Session Thread (Claude API, Managed Agents beta). The entry has a `configs` array and a `default_config` that is enabled with a permission policy of `always_ask`. The same agent's `execution_identity` has type `service_account`.

```json
"tools": [
  {
    "configs": [],
    "default_config": {
      "enabled": true,
      "permission_policy": {
        "type": "always_ask"
      }
    },
    "type": "agent_toolset_20260401"
  }
]
```